For each Canva row of a content calendar, the social-content-engine skill's worked example (Anthropic's small-business plugin) fires three candidate designs in parallel, exports all three to permanent PNGs and has Claude look at every one. On row 1 of the sample run for Okonkwo Mechanical, candidate 2 returns with template-default lorem text in the headline. Claude regenerates that candidate alone, leaving the other two in place, then presents three good options as a single carousel from which the owner picks one.